**Design note: a Claude Code cloud gateway on public address space**

*Problem.* By default, Claude Code's `/login` connects to any cloud gateway on a private address and to nothing else. Some organizations number their internal network from public IPv4 blocks, which leaves their gateway outside that rule.

*Approach.* The setting `gatewayInternalNetworks`, which requires Claude Code v2.1.268 or later and is unset by default, declares those public blocks. With it, `/login` also accepts a gateway whose address falls inside a listed block.

*Connection constraints.* The connection to such a gateway has to be direct. The machine's own address on that connection must also be inside the same block as the gateway.

*Delivery.* The key is managed-only and is read only from a source on the machine: `managed-settings.json`, the macOS plist, the Windows HKLM registry, or a policy helper. A copy in HKCU or in server-managed settings is ignored.

*Value.* It is an array of strings with these limits:

- at most four IPv4 CIDR blocks;
- each block from `/8` to `/32`;
- no block overlapping another, and none overlapping private space.

```json
{
  "gatewayInternalNetworks": ["203.0.113.0/24"]
}
```

The block above is a documentation range and has to be replaced with the organization's own. Claude Code refuses documentation ranges, the ranges that VPN and NAT64 clients use locally, and reserved space that no network is numbered from, such as multicast.

*Failure mode.* When an entry is invalid, or the value isn't a list of strings, `/login` names the problem and refuses new gateway sign-ins on that machine until the value is corrected.